A family doctor spends a large part of her day reading through patient records and wants a measured result, not a promise, before she believes AI can help. Anthropic's case study summary for Elation Health supplies a number. It says Elation Health reduced chart review time by 61% with Claude, helping primary care clinicians spend less time on documentation and more on patients. The 61% figure applies to chart review time at Elation Health as Anthropic reports it. Kyna Fong, CEO and Co-Founder of Elation Health, says on Anthropic's Claude healthcare solutions page that the company chose Claude "for the strength of its model and its reputation for responsible AI," and calls that balance of performance plus trust "a decisive factor."